**What does `ant apply` have to do with a PHP app that uses Claude Managed Agents? I expected the SDK to handle everything.**

`ant apply` is the CLI command Anthropic recommends for managing definitions. You describe your agents and environments in version-controlled files, and `ant apply` syncs them. That makes the CLI responsible for the control plane, meaning the create and update operations.

Your PHP code takes the data plane: it runs sessions by calling `$client->beta->sessions->create` with the stored agent ID. The SDK can create agents and environments too, and that route is there for cases where you must provision programmatically. Even then the create call goes in setup, away from request handling.